**`decider: "person"` in a mod's `tool.check` answer**

`decider: "person"` is a value that a Claude Code mod can include in its answer to a `tool.check` event.

```
decider: "person"
```

When the answer carries it, the ask, meaning the request for approval of the tool call, can be approved only by the permission dialog or by a host's callback. If there is nobody who can be asked, the call is refused, and the refusal comes with the reason the mod gave.